**Fleet audit: checking thinking behavior across Claude model IDs**

A team that calls several Claude models should audit thinking (the reasoning that the Claude API returns in `thinking` content blocks) model by model, since defaults differ. Anthropic's thinking troubleshooting guidance lists these IDs as supported:

- Fable: `claude-fable-5-2`, `claude-fable-5-1`, `claude-fable-5`
- Mythos: `claude-mythos-5-2`, `claude-mythos-5-1`, `claude-mythos-5`, `claude-mythos-preview`
- Opus: `claude-opus-5-6`, `claude-opus-5-5`, `claude-opus-5`, `claude-opus-4-8`, `claude-opus-4-7`, `claude-opus-4-6`, `claude-opus-4-5-20251101`
- Sonnet: `claude-sonnet-5-6`, `claude-sonnet-5-5`, `claude-sonnet-5`, `claude-sonnet-4-6`
- Haiku: `claude-haiku-5-5`, `claude-haiku-4-5-20251001`

Record three findings for every ID in use.

**Does it think unprompted?** Claude 5 and later models do. Certain other models leave thinking off until a request includes `thinking`. The difference shows up on the invoice: thinking is charged as output, so a code path written for an off-by-default model starts incurring that charge once it points at a Claude 5 or later model.

**What does a thinking block contain?** The `display` key inside `thinking` decides. Many models fall back to `"omitted"`, under which a block carries its signature and no text. Passing `"summarized"` is the remedy for a blank field. A blank block that has a signature is valid, and it goes back to the API just as any other block would.

**Does it have summary quirks?** Flag `claude-opus-5-6` and `claude-sonnet-5-6`. Under `"summarized"`, Claude Opus 5.6 and Claude Sonnet 5.6 may still hand back a block with no text, including in responses that finish normally. When these two models stream, a summary shows up only after its reasoning is over, and there is no request option that makes it come sooner.